Two fifth-grade teachers who share a hallway both used AI to prepare a field trip packet. They plan to meet over lunch, lay the packets side by side, and decide whose turned out better.

Claude Academy's course AI Fluency for K-12 Educators sets up that meeting differently. At the end of its "End-to-end 4D workflow" exercise, where an educator applies Delegation, Description, Discernment, and Diligence to a real task and keeps notes along the way, the educator brings the log to a colleague and debriefs. The purpose is to share processes, not to compare outputs. Each teacher therefore brings her log and talks through how she framed her requests, whether she revised a prompt, what she threw out and why, and where she looped back or changed course.